Removing Web Search or Web Fetch from just the Claude tab or just Code sessions can be done with a menu in Claude Desktop on third-party (3P). In the in-app configuration window, find the tool's row under **Disabled built-in tools** and pick **Claude only** or **Code only**; **Everywhere** removes it from both. There is no need to add `mcp__none__none` manually, because the window inserts that no-match placeholder itself when the list calls for it. Devices must run 19.9903.0 or later for a per-part removal to apply.